`input_schema` is the part of a Claude API tool specification that describes the function's arguments in JSON Schema. It is an object schema: `"type"` is set to `"object"`, `properties` maps each argument name to its definition, and `required` lists the names of the required arguments. A `get_weather` tool with a required string property `location` has this shape:

```python
"input_schema": {
    "type": "object",
    "properties": {
        "location": {
            "type": "string"
        }
    },
    "required": ["location"]
}
```

A finished schema should also give `location` its own detailed `description`.